At a robotics startup, the rule is that a person sends code to the remote. Daniel, the platform lead, noticed that Claude Code can commit a developer's work and push the branch when asked to get a pull request ready, and he wants that push to stay in human hands across the company.

The push comes from `/ship`, and a deny rule stops it. Daniel puts a rule such as `Bash(git push *)` in managed settings as a deny rule, and `/ship` then leaves its own commit and push to the developer. With the rule in place, no watch starts either. A watch is Claude's ongoing work on a pull request's failing checks, conflicts, and comments.

A rule that only asks isn't enough here, because `/ship` can still commit and push without that prompt.